Tomás leads a team that shares one repository, and he dislikes tools that quietly drop files into a project or pull in extra software. A colleague has proposed the E2e plugin from the Claude plugin marketplace, which is for writing, running and debugging tests. Tomás wants to know what it will do without telling anyone.

The plugin's marketplace listing addresses his worry. According to the listing, E2e asks first in three kinds of cases: before saving a telemetry ID, before installing other tools, and before writing config, skills, tests or reports. For Tomás, the third case covers the files he cares about, since a new test or a configuration file comes after a question to the user.

The word "other" matters in the second case. The listing states separately that the plugin installs e2e@0.26.1 in Claude's plugin cache and starts its MCP server.